**After loosening the filtering language in our Claude Opus 4.8 review prompt, we get longer reports. My lead wants proof it's an improvement. How do I show that?**

Measure it on cases where you know the answers. Take a subset of your evals or test cases, run the prompt against it, and iterate on the wording to validate gains in recall or F1 score. Recall is the share of real bugs that get reported, and F1 combines recall with precision, the share of reports that are real.

Longer output alone doesn't establish either gain. Prompt wording affects these numbers on Claude Opus 4.8: conservative instructions such as "be conservative" typically raise precision while measured recall can fall. Scoring the old and new prompts on the same subset gives your lead a direct comparison.